**Vertex global endpoint and per-endpoint base URLs in anthropic-sdk-java**

Reaching the Vertex global region endpoint from Java became supported on 2025-07-18, together with base URLs handled on a per-endpoint basis. The release that delivered them also supported Search Result Content Blocks and put a new method named `withOptions` on the client. In the version history of Anthropic's Java SDK, this release is 2.2.0.